A data engineer named Hana edits a Python module and a Markdown file, then wonders why her end-of-task check reported that no code had changed. She is using the `validate-commit.sh` hook script from the example `code-quality` plugin in Anthropic's plugin-dev plugin (anthropics/claude-plugins-official), and she had not staged the module. The script builds its list like this:

```bash
CHANGED_FILES=$(git diff --name-only --cached | grep -E '\.(js|ts|py)$' || true)

if [[ -z "$CHANGED_FILES" ]]; then
  echo '{"systemMessage": "No code files changed. Validation passed."}'
  exit 0
fi
```

The `--cached` flag limits the list to staged files, and the pattern keeps only names ending in `.js`, `.ts` or `.py`. When nothing matches, the script prints the message shown and exits 0. Once Hana stages the Python module it is linted, while the Markdown file is still skipped.